**Per-mode `.env` files in Zoom Team Chat apps**

Per-mode env files are separate `.env` files that an app keeps for each of its modes, such as `project/team-chat-api/.env` and `project/chatbot-api/.env`. The Team Chat troubleshooting guide in the partner-built Zoom plugin (anthropics/knowledge-work-plugins) warns that credentials may exist while the wrong file gets loaded. If an app is organized this way, the guide says its runtime should load those files explicitly, and the loaded config should be verified through a health/config endpoint before anyone debugs the OAuth logic.